`commercial-legal`, `corporate-legal`, `employment-legal` and `privacy-legal` are four plugins in Anthropic's Claude for Legal repository. `commercial-legal` covers in-house commercial work: vendor, NDA and SaaS review, renewals and escalations. `corporate-legal` covers M&A diligence, closing checklists, board consents and entity compliance. `employment-legal` covers hire and termination review, worker classification, leave and investigations. `privacy-legal` covers data processing agreements (DPAs), data subject access requests (DSARs), privacy impact assessments (PIAs), privacy triage and policy monitoring.